**Design note: a latency dashboard for Claude Code**

This dashboard separates time spent on API requests from time spent running tools, using two OpenTelemetry events that Claude Code exports.

**API panel.** The data comes from `claude_code.api_request`. We chart `duration_ms` for the full request and `ttft_ms` for the initial wait. The second name abbreviates "time to first token," but the clock actually runs from the start of the request until the first event of the response stream arrives, and that event precedes the first token. The panel is therefore titled "time to first stream event." Machines on versions before v2.1.268 don't send `ttft_ms`.

**Breakdowns.** Three attributes split the panel:

- `speed` is `"fast"` or `"normal"`, depending on whether fast mode was active.
- `query_source` names the subsystem behind the request, for example `"repl_main_thread"`, `"compact"`, or `"agent:custom"` for a user-defined subagent.
- `effort` is `"low"`, `"medium"`, `"high"`, `"xhigh"` or `"max"`. It is missing whenever Claude Code sends no effort level, as with a model that lacks effort support, so the chart needs a "none" group.

**Interrupted requests.** On v2.1.349 or later, `request_status` marks them: `"cancelled"` when Claude Code quit reading the response, `"failed"` when the stream broke. The attribute is otherwise absent. These rows get a separate series, and they stay out of any tokens-per-second figure because their `output_tokens` may be estimated.

**Tool panel.** `claude_code.tool_result` is logged when a tool completes. We group its `duration_ms` (milliseconds of execution) by `tool_name`, split on `success` (the strings `"true"` and `"false"`), and plot against `tool_input_size_bytes` and `tool_result_size_bytes`. MCP tools can be grouped further by `mcp_server_scope`.